Logs from a hotel concierge bot show two odd patterns. Some requests fail with a 400 error. Others succeed, yet the turn that introduces a freshly defined tool misses the prompt cache completely. Every entry in the bot's `tools` array is marked `defer_loading: true`, which withholds a tool until it is surfaced.

Both symptoms come from that all-deferred array. The Messages API rejects it with a 400 error unless two things hold together: the request sends the `inline-tools-2026-09-15` beta header, and `messages` contains a `tool_addition` block. When both are present the request goes through, but the first tool defined by value costs one full cache miss.

The developer fixes both problems by leaving one tool in `tools` non-deferred, for example a basic hotel-information lookup. A tool search tool also counts as non-deferred. Mid-conversation tool changes remain in beta.